**Planned rollout for Claude and Claude Code, as of September 25, 2026**

Two products, Claude and Claude Code, were due to share a rollout in the weeks after September 25, 2026. Anthropic gave the timing only as "the coming weeks" and mentioned it while describing plugins as the main way for third-party developers to extend Claude. What it said would roll out across both products was one discovery experience.